**Q: One of our MCP servers runs in the same namespace as the Claude Enterprise MCP tunnel's Helm release. With the chart's egress policy on, I only need to list the servers outside that namespace, right?**

List that one too. The chart's egress policy, enabled with `networkPolicy.egress.enabled: true`, has a default rule that allows pods in the release's namespace, but the first entry under `networkPolicy.egress.mcpServers` ends that rule. From then on, every MCP server needs its own entry, wherever it runs. An entry identifies a server by labels and namespace or by CIDR, and it includes a port:

```yaml
networkPolicy:
  egress:
    enabled: true
    mcpServers:
      - {labels: {app: docs-mcp}, namespace: docs, port: 8080}
      - {cidr: 10.0.12.7/32, port: 9000}
```